**List User Profiles: response fields and headers**

List User Profiles (`GET /v1/user_profiles`) on the Claude API responds with an object that has two fields. `data` is an array of `UserProfile` objects, the profiles on the current page. `next_page` is either a cursor string for fetching the next page or `null` when nothing remains. The endpoint accepts two optional headers, `anthropic-version` and `anthropic-workspace-id`.